A general counsel remembers roughly how long a regulator's review took on an earlier acquisition and wonders whether that figure can go straight into the new deal's timeline. The closing-checklist skill in the corporate-legal plugin of Anthropic's claude-for-legal repository does not allow Claude to work that way. It notes that antitrust, foreign-investment and sector-specific approvals, such as HSR-style filings, CFIUS and industry regulators, have jurisdiction-specific mechanics, thresholds and timing windows that change. Before populating such an item, Claude is told to take the name of each regulatory condition from the purchase agreement and research the currently operative mechanics: who files, when, what triggers a second request, and what the waiting period is. It must cite primary sources and verify that they are current. The instruction is direct: "Do not populate a timing assumption from memory."